# Lab exercise: a Java ticket classifier on Claude Haiku 4.5 in Amazon Bedrock

**Goal.** Send one Messages API request from Java to Amazon Bedrock's `bedrock-mantle` endpoint and print the reply.

**Step 1: pick the model string.** On this endpoint a model ID opens with `anthropic.`, the provider prefix. Claude Haiku 4.5 is `anthropic.claude-haiku-4-5`, and it is open to all Amazon Bedrock customers.

**Step 2: write the program.** Java keeps the ordinary `AnthropicClient` and attaches a backend to it. `BedrockMantleBackend.fromEnv()` finds the region through the default AWS Region provider chain, so set `AWS_REGION` first if nothing else supplies one.

```java
import com.anthropic.bedrock.backends.BedrockMantleBackend;
import com.anthropic.client.AnthropicClient;
import com.anthropic.client.okhttp.AnthropicOkHttpClient;
import com.anthropic.models.messages.ContentBlock;
import com.anthropic.models.messages.Message;
import com.anthropic.models.messages.MessageCreateParams;

void main() {
    AnthropicClient client = AnthropicOkHttpClient.builder()
        .backend(BedrockMantleBackend.fromEnv())
        .build();

    Message message = client.messages().create(
        MessageCreateParams.builder()
            .model("anthropic.claude-haiku-4-5")
            .maxTokens(1024)
            .addUserMessage("Label as bug or question: the export button is gray.")
            .build()
    );

    message.content().stream()
        .filter(ContentBlock::isText)
        .findFirst()
        .ifPresent(block -> IO.println(block.asText().text()));
}
```

The final statement keeps only text blocks, takes the first one and reads it with `block.asText().text()`.

**Step 3: vary the model.** Substitute `anthropic.claude-sonnet-5` to try Claude Sonnet 5, which also has open access. Before trying Claude Sonnet 5.5 (`anthropic.claude-sonnet-5-5`) or Claude Haiku 5.5 (`anthropic.claude-haiku-5-5`), read their criteria under Amazon Bedrock model access in the AWS console.

**Extension.** Claude Code can carry out a model migration for you. Bring it to the newest release with `claude update`, then enter `/claude-api migrate this project to the latest Claude Opus model`.